Either `roles/claude.user` or `roles/claude.admin`, granted on the Google Cloud project, fully equips a self-hosted sandbox worker on Claude Models on Google Cloud (Anthropic managed). Both IAM roles contain `environments.processWork`, which lets the worker poll for work and acknowledge, send heartbeats for, stop and update work items. They also contain the other permissions that running a session takes. Examples are `sessions.get` for reading the session and its events, `sessions.update` for sending tool results, and `skills.get` for downloading the agent's skills.